Filing an outdated note under another folder of a Claude Managed Agents memory store (public beta) is a rename, and the same method that edits text performs it. Supplying just the new location renames the memory; supplying new text as well rewrites it in the same request. The destination must be free, or the API returns `409` with `memory_path_conflict_error`. The method in the Python SDK is `memories.update`, with its `path` and `content` arguments.

```python
client.beta.memory_stores.memories.update(
    mem.id,
    memory_store_id=store.id,
    path="/notes/a.md",  # rename only
)
```